Engagement is one of the 0–25 scoring dimensions in the lead-triage skill of Anthropic's small-business plugin, which ranks HubSpot leads. Only signals from the last 30 days count, and older ones score 0. An email reply in the last 14 days earns +15. An email open in the last 7 days with no reply earns +8, and a site visit in the last 7 days earns +5. More than 3 outreach attempts with no reply costs the lead −5.